By default, a Claude Enterprise member finds out the fate of a request for a higher spend limit through an email from Anthropic, sent on approval as well as on denial. An organization whose own tooling already delivers that news may not want Anthropic's message too. The Spend Limits API lets the admin integration skip it for a given decision: include `suppress_notification: true` when calling the approve or deny endpoint for the increase request.